**Q: I thought the Up arrow in Claude Code only remembered what I typed since launch. Are yesterday's prompts gone once I quit?**

They're still reachable. Claude Code records the prompts you type, and Up-arrow recall extends into past sessions of the same project, so you can step back beyond the current session.

One detail explains why the list can look shorter than you expect: back-to-back duplicates are collapsed. If you submit `run the tests` and then immediately submit `run the tests` again, history holds a single entry for both. Pressing Up past that entry takes you to the previous distinct prompt rather than showing the same text a second time.